**Q: My lab was approved for Anthropic's research credits, which is great news! I mostly chat with Claude in the browser, so can I put the credits toward that?**

No. The free credits that Anthropic grants through its External Researcher Access Program, which supports AI safety and alignment researchers, are for API use only. They do not apply to the Claude web app, so your browser chats with Claude aren't covered by the award. To spend the credits, your experiments need to call the Claude models in Anthropic's standard model suite through the API, from the account that received the credits.